**Reference card: request IDs and headers in each Anthropic SDK language**

Where the request ID lives depends on two things: the SDK language, and whether the Claude API call succeeded or came back as an error response. The ID itself is the unique value of the `request-id` response header.

| SDK | ID on an SDK error | ID after success | Other response headers |
| --- | --- | --- | --- |
| Python | `request_id` | `_request_id` on the response object | `with_raw_response` |
| TypeScript | `requestID` | `_request_id` on the response object | `.withResponse()` |
| Rust | `request_id()` | `request_id()` on the response object | `.with_response()` |
| C# | `RequestID` | raw-response accessor | `WithRawResponse` |
| Go | `RequestID` | raw-response accessor | `option.WithResponseInto()` |
| Java | `requestId()` | raw-response accessor | `.withRawResponse()` |
| PHP | `getRequestID()` | raw-response accessor | `->raw` |
| Ruby | `request_id` | middleware | middleware |

Three patterns make the table easier to remember:

- Python, TypeScript and Rust put the ID directly on top-level response objects. In Python, `message._request_id` works right after `client.messages.create(...)`.
- In C#, Go, Java and PHP, the raw-response accessor named in the last column does double duty. It exposes the request ID of a successful call as well as headers such as `anthropic-organization-id` and `anthropic-workspace-id`.
- Ruby is the one SDK that uses middleware for both jobs.

Spelling matters when porting code. TypeScript names the value `_request_id` on a successful response but `requestID` on an error, and Java's method is `requestId()` while PHP's is `getRequestID()`.